**Streaming from Claude in Swift via `LanguageModelSession`: I append each chunk to my text view and the text keeps repeating. Why?**

The elements aren't deltas. With the Claude for Foundation Models Swift package (beta, OS 27 betas), `streamResponse(to:)` delivers the response incrementally, and every element is a cumulative snapshot holding the whole response so far. Appending snapshots duplicates everything that came earlier. Replace the displayed text with `partial.content` each time.

```swift
let stream = session.streamResponse(to: "Summarize today's top science stories.")
for try await partial in stream {
  print(partial.content)
}
```

Here `session` is a `LanguageModelSession`, Apple's session type, created with a `ClaudeLanguageModel` as its model.